Unify is a plugin listed in the Claude marketplace, at claude.com/marketplace/plugins/unify. Its listing sums up the plugin in one line: "Find, enrich, and sequence prospects from 40+ data sources." Prospects are the potential customers a sales team wants to reach. According to the listing, a user who adds Unify to Claude can carry out all three steps, finding, enriching and sequencing, inside one chat.